# Design note: who pays for a request, and why batches stay on our bill

**Context.** Our service calls the Claude API for customers who each have a user profile. We considered charging their usage to them directly, including work sent through the beta Message Batches endpoint, `POST /v1/messages/batches`.

**The mechanism.** The optional beta Messages API parameter `billing_policy` declares which organization is billed for a request:

```json
{"type": "billing_policy", "bill_to": "user_profile"}
```

This value bills the customer behind the user profile named in the `anthropic-user-profile-id` header instead of our organization. Two conditions must hold: the customer has linked an Anthropic organization to the profile, and has allowed our organization to bill it. If either is missing, the request is rejected rather than billed to us. Omitting the field, or sending the default `"bill_to": "self"`, bills us as usual.

**The constraint.** The batch endpoint accepts `anthropic-user-profile-id` as an optional header, along with `anthropic-version`, `anthropic-beta` and `anthropic-workspace-id`. Accepting the header does not mean that customer billing works there. Message Batches does not currently support `"bill_to": "user_profile"`.

**Failure mode.** A batched request that sets `"bill_to": "user_profile"` receives an `errored` result with an `invalid_request_error`. Neither we nor the customer is billed for it. The failure is confined to that request, and the other requests in the batch run as usual.

**Decision.** Our batch builder strips `billing_policy` from every request's `params`. Sending `"bill_to": "self"` would be equally valid. Work that must be billed to the customer is kept out of batches.